Dagster+ MCP, the Claude marketplace plugin for investigating and acting on a Dagster+ deployment, includes four metrics tools:

```
get_asset_metrics
get_asset_selection_metrics
get_deployment_metrics
get_job_metrics
```

Their names refer to an asset, an asset selection, a deployment and a job. Alongside them the plugin lists `get_deployment_info`, a second tool with the deployment in its name, separate from `get_deployment_metrics`.